**Translating a Python script to Go. It passes `workspace_id` to the Google Cloud client; same spelling over there?**

The spelling changes. In Go, the beta SDK client for Claude Models on Google Cloud (Anthropic managed) uses `Project` and `WorkspaceID`. Your Python original looks like this:

```python
from anthropic import AnthropicGoogleCloud

client = AnthropicGoogleCloud(
    project="my-project-id",
    workspace_id="wrkspc_01AbCdEf23GhIj",
)
```

The base names are `project` and `workspace_id`, and other languages adapt them. TypeScript and PHP write the workspace option as `workspaceId`. Java calls `.project()` and `.workspaceId()`, while Rust calls `.project()` and `.workspace_id()`. C# sets `GoogleCloudClientOptions.Project` and `GoogleCloudClientOptions.WorkspaceId`. In every language, a value passed at client creation wins over the corresponding environment variable.